Before Claude can use information from your code, you need a function that produces it and a JSON schema specification describing that function. You then send the schema along when you call Claude. If Claude asks for the tool, you run it and hand the results back. Those five actions (write, specify, call, run, return) make up the procedure for adding a tool to Claude in the Claude with Amazon Bedrock course.